**Where to set config and temp directory variables for Claude Code**

The shell, user settings, or managed settings are where `CLAUDE_CONFIG_DIR`, `CLAUDE_CODE_TMPDIR`, and `TMPDIR`/`TMP`/`TEMP` were to be set as of Claude Code 2.1.251, released on August 28, 2026. Exporting a value before launch looks like this:

```bash
export CLAUDE_CONFIG_DIR=/path/to/config
claude
```

One location stopped working for these variables in that release, namely `env` in the project-level `.claude/settings.json` file.